The Xero plugin for Claude includes four tools that concern invoices and receivables, the money that customers owe a business:

```
get_invoices
show_invoices_summary
get_repeating_invoices
get_aged_receivables
```

Of the plugin's 20 tools, `show_invoices_summary` is the only one whose name does not begin with `get_`. The plugin connects Claude to Xero with read-only access.